**One sandbox claim out of dozens refused its patch while I was storing self-hosted Claude Managed Agents objects as `v1beta1` on GKE. Can I skip it?**

No. In step 4 of the move from the Agent Sandbox `v1alpha1` API, a cluster-wide loop runs this empty patch on every sandbox, sandbox claim, sandbox template and sandbox warm pool:

```bash
kubectl -n "$namespace" patch "$type" "$name" --type=merge -p '{}'
```

Find out why the patch was refused, fix that cause, and run the loop again. The step is complete only when every output line ends in `patched (no change)`, so repeat as often as it takes. Step 5 records `v1beta1` as the only stored version, and Kubernetes doesn't check your earlier work. After `v1alpha1` is gone, a missed object can't be read or deleted.